# Design note: what a "You should know" check sends and costs

"You should know" is a built-in Claude Code plugin (v2.1.287 or later, off by default). Its job is to surface a single point you might have missed, for example a tradeoff Claude made silently or a result that may be wrong, as a short "Heads up" line above the prompt input.

## The side agent

The notes come from a side agent that looks back over the conversation at intervals during a longer task. It runs as its own request to the session's model and carries no tools. It can't open files or execute commands, and it has no means of changing what Claude does.

## Contents and billing of a check

Every check is a background request that counts toward your plan's usage limits or your API costs.

| Part | Billing |
| :- | :- |
| Conversation so far, tool results included | Read from the session's prompt cache on the same terms as Claude's own next request |
| The mod's instructions, several thousand tokens | Billed in full on every check |
| The side agent's reply | Billed in full on every check |

The request begins with what's already in Claude's context. After it come the mod's instructions and the text of your recent notes.

## Observing checks

To watch checks as they occur, set `CLAUDE_CODE_YOU_SHOULD_KNOW_DEBUG=1` in the shell before launching Claude Code:

```bash
CLAUDE_CODE_YOU_SHOULD_KNOW_DEBUG=1 claude
```